# The nf-core/rnaseq Samplesheet and Its Strandedness Column

A run of the nf-core/rnaseq pipeline learns about its samples from a samplesheet, a CSV file with one row per sample in the example shown. The nextflow-development skill in Anthropic's Bio-Research plugin describes the format for version 3.22.2 with this example:

```csv
sample,fastq_1,fastq_2,strandedness
CONTROL_REP1,/path/to/ctrl1_R1.fq.gz,/path/to/ctrl1_R2.fq.gz,auto
CONTROL_REP2,/path/to/ctrl2_R1.fq.gz,/path/to/ctrl2_R2.fq.gz,auto
TREATMENT_REP1,/path/to/treat1_R1.fq.gz,/path/to/treat1_R2.fq.gz,auto
```

Only one of the four columns is optional. That column is `fastq_2`, the absolute path to the R2 reads, and it stays empty when the data are single-end. The other three must be filled. Names in `sample` are alphanumeric and may contain underscores, as `CONTROL_REP1` does. The `fastq_1` column gives the absolute path to the R1 reads. The last column, `strandedness`, takes one of four words: `auto`, `forward`, `reverse` or `unstranded`.

All three example rows use `auto`, which the skill's reference recommends and which means that strandedness is inferred from the data. The remaining values correspond to protocol types. In the reference's guide, TruSeq Stranded and dUTP protocols are matched with `forward`, ligation-based protocols with `reverse`, and non-stranded protocols with `unstranded`.

Inference does not always succeed. For the case in which strandedness detection fails, the reference's advice is to state the value explicitly, with `--strandedness reverse` as the form it gives. A low alignment rate is treated as a separate problem, for which the reference recommends confirming that the genome matches the species and examining FastQC for adapter contamination.